**Q: I'm new to this. I've picked the content categories for my Claude app, but do they all share a prompt? And how does the user's topic get in there?**

Each category gets its own prompt. In a routing workflow, where input is categorized first and then handled by a specialized pipeline, you write a specific prompt per category that captures the right tone and approach for that type of content.

Write each one as a template with a placeholder such as `[TOPIC]` standing in for the user's input. An educational video script template might open with "Develop a clear, engaging script about [TOPIC]", while an entertainment template might open with "Write a high-energy, culturally-relevant script about [TOPIC]". After Claude classifies the input, your application puts the user's topic into the matching template and sends it to Claude.